Diego's Claude Code plugin already has `hooks/hooks.json`, `.mcp.json` and `.lsp.json`. He wants to add a second hooks file and another server, and fears that declaring them will switch off the originals.

In the manifest, `.claude-plugin/plugin.json`, the keys `hooks`, `mcpServers` and `lspServers` load together with those three default files respectively. Each accepts a path to a `.json` file, an inline config object, or an array of either. Inline MCP and LSP server configs are keyed by name, and `mcpServers` also accepts `.mcpb` or `.dxt` bundles.

```json
{
  "name": "deploy-tools",
  "hooks": "./config/extra-hooks.json",
  "mcpServers": {
    "deploy-api": {
      "command": "node",
      "args": ["${CLAUDE_PLUGIN_ROOT}/server.js"]
    }
  }
}
```

He should give the new MCP server its own name, because a server name declared later replaces an earlier one.